**When an MCP URI pattern can state a MIME type**

If the resources matched by one URI pattern differ in type, a Model Context Protocol (MCP) server leaves `mimeType` off that pattern's description, because the field belongs there only when every match shares a type. A minimal description holds the RFC 6570 pattern for building resource URIs in `uriTemplate`, along with a `name`:

```json
{
  "uriTemplate": "file:///{path}",
  "name": "Project Files"
}
```

A server may add `title`, `description`, `icons` and `annotations` as well. Specification version 2026-07-28 calls this structure a resource template definition.